Prompts, skills and tool descriptions together form what is called the prompt surface, and reviewing them can cut Claude API cost with output quality intact. Such a review belongs to input-token hygiene, a free-win lever. A developer who invokes `/claude-api cost-optimize` gets it as one step within the wider cost pass. Someone who wants nothing beyond that review, leaving caching, batching, effort and model choice aside, uses the claude-api skill's `prompt-audit` subcommand.